**The "What was assumed" part of a Claude API latency report**

"What was assumed" is the part of a Claude API latency optimization report that records the conditions behind the result. It lists the scope of the work, the wait and the percentile being optimized, the quality bar, the cost limit and the platform. It also notes where and when the baseline was measured. In the report's order, it comes directly after the results.